**Worked example: a dashboard project with the Subframe plugin for Claude**

Suppose a designer wants a dashboard of several screens and uses Subframe, the UI design plugin in the Claude marketplace. The tool names below are the plugin's own, matched by name to each stage of the work.

*Setting up.* The plugin offers `create_project`, along with `create_page` and `create_component`, for new work.

*Bringing in assets.* The designer has a typeface, an icon set and some pictures. The relevant tools are `add_fonts`, `add_icons`, `add_images` and `create_asset_upload`. Should an asset turn out to be unwanted, `delete_fonts`, `delete_icons` and `delete_images` are available.

*Designing.* For the screens and their parts, the plugin has `design_page`, `design_component` and `design_snippet`. Revisions correspond to `edit_page` and `edit_component`, and there is also a `duplicate` tool.

*Making a late change.* After several screens exist, the designer decides to alter a shared component. In Subframe the design system, which is the project's set of components and design tokens (named style values), acts as a single source of truth. Every screen updates when a component or token changes, and a screen added afterward is designed with those same components and tokens.

*Sharing.* A colleague asks to see the result. Subframe exports a page or a component as a PNG, JPG or PDF, so the designer can send the main dashboard page as a PDF or only the revised component as a PNG.